A logistics company keeps its shipment-tracking MCP server inside a Kubernetes cluster, and a developer wants Claude to call it. Her `values.yaml` is finished, and she needs the command that puts everything on the cluster.

MCP tunnels, in research preview on Claude Platform, fit this need. Anthropic's Helm chart installs the tunnel stack as a single Deployment and attaches it to a tunnel. She installs chart version 2.1.0 like this:

```bash
helm install mcp-tunnel \
  oci://us-docker.pkg.dev/anthropic-public-registry/charts/mcp-tunnel \
  --version 2.1.0 \
  --namespace mcp-tunnel --create-namespace \
  -f values.yaml
```

This command does not depend on how credentials are provisioned. It works unchanged with programmatic access, where the chart's setup component authenticates through Workload Identity Federation, and with manual provisioning, where she supplies the credentials as Secrets. The two paths differ in the preparation and in the contents of `values.yaml`.